**Paying the cache-read rate on a Claude Fable 5 fallback request**

A prompt prefix that was already cached need not be billed as a fresh cache write when a blocked Claude Fable 5 request moves to its fallback model, Opus 4.8. The carried-over prefix is priced at the reduced cache-read rate. The blocked request itself is not always free, since some that are stopped before producing output are billed. Applications that do not use the API's server-side fallback get the reduced rate only through a fallback credit token, which the fallback middleware in the Anthropic SDK redeems for them.